**Choosing a client class in the Anthropic PHP SDK**

The place where Claude is accessed decides which class a PHP application uses. Alongside the standard client, the SDK supports three cloud platforms: Amazon Bedrock, Google Vertex AI and Microsoft Foundry.

| Access path | Class | How it is created | Extra Composer package |
|---|---|---|---|
| Standard Claude API | `Anthropic\Client` | `new` | |
| Amazon Bedrock | `Anthropic\Bedrock\MantleClient` | `new` | `aws/aws-sdk-php`, to read AWS credentials from the environment |
| Google Vertex AI | `Anthropic\Vertex\Client` | `fromEnvironment()` | `google/auth` |
| Microsoft Foundry | `Anthropic\Foundry\Client` | `fromEnvironment()` | |

**Standard API.** Write `$client = new Client();` after `use Anthropic\Client;`. The credential comes from the `ANTHROPIC_API_KEY` environment variable or from another configured source, for instance a profile made with `ant auth login`.

**Bedrock.** `MantleClient` targets the Messages-API Bedrock endpoint and takes the AWS region as an argument:

```php
use Anthropic\Bedrock\MantleClient;

$client = new MantleClient(awsRegion: 'us-east-1');
```

**Vertex AI.** The constructor is private, so a static method builds the client from a region and a project ID:

```php
use Anthropic\Vertex;

$client = Vertex\Client::fromEnvironment(
    region: 'global',
    projectId: 'my-project-id',
);
```

**Foundry.** This constructor is private as well. Supply either `baseUrl` or `resource`, since one of the two is required. The key is taken from `ANTHROPIC_FOUNDRY_API_KEY`.

```php
use Anthropic\Foundry;

$client = Foundry\Client::fromEnvironment(
    baseUrl: 'https://<resource>.services.ai.azure.com/anthropic/v1',
);
```